**How to reconcile a payroll entry after posting**

The payroll-prep skill in Anthropic's small-business plugin, found in the GitHub repository anthropics/knowledge-work-plugins, tells Claude to verify four things once a payroll journal entry has been posted. The steps come from its Books Sync reference.

**Step 1: Compare the totals.** Confirm that total debits equal total credits. The credit side of a standard entry has three lines: payroll liabilities for taxes withheld, which is employee withholding; payroll liabilities for employer taxes, which is the employer share; and cash.

**Step 2: Match net pay to the bank.** The cash credit represents net pay actually disbursed. Check that the net pay in the entry matches the actual bank debit from the payroll provider.

**Step 3: Count the hours.** Hours allocated to jobs should sum to total paid hours, minus whatever went unallocated. Unallocated hours are those with no job assigned.

**Step 4: Check the period.** The period that the entry lands in should match the pay date. It should not follow the end date of the pay period.

The fourth step catches the month-end straddle, where a pay period closes in one month and is paid in the next. The skill's example is a period ending March 31 with a pay date of April 4. That run posts to April cash. If the owner accrues, meaning that wages are recorded in the month they were worked, it also posts to March wages. Claude is told to ask the owner which treatment the business uses and not to pick one on the owner's behalf.